**My Zoom Video SDK event callbacks are flaky in React Native. I attach listeners after the join finishes, and I suspect I should be doing it earlier. Is that a fair guess?**

It is. For event callbacks that appear inconsistent, the first recommendation in the Zoom plugin's React Native Video SDK troubleshooting guide is to register listeners before joining, where possible. The Zoom plugin is a Claude plugin in the repository anthropics/knowledge-work-plugins.

Two more checks go with it. Avoid duplicate listeners in multiple screens, so look for places where more than one screen subscribes to the same events. Also make sure that cleanup or unsubscription happens on unmount, which is when React removes a component from the app.